**Custom prompts via `-p` in GitLab jobs**

A custom prompt is the task-specific instruction text passed to Claude Code through the `-p` flag in a GitLab CI/CD job (the integration is in beta). Each job can have a prompt of its own, so a review job, an implement job and a refactor job may all give Claude different instructions. A review job might run:

```bash
claude -p "Review this MR"
```

Coding standards and project conventions belong in `CLAUDE.md`, the other primary way to guide Claude.